The `pre-meeting` skill in Anthropic's Claude for Financial Advisors plugin draws on several kinds of third-party systems when it prepares a client review document. CRM context comes from Salesforce, Redtail or Wealthbox. Portfolio data comes from Orion Connect, Addepar or Envestnet/Tamarac. Custodial data is pulled from the custodian, Schwab, and estate and tax status is pulled from the estate platform, Wealth.com.